The Virtual Agent Knowledge Base Sync Pipeline, a use case in the partner-built Zoom plugin for Claude in anthropics/knowledge-work-plugins, lists three situations in which it applies. The first is that the source-of-truth knowledge base (KB) is held in another content management system (CMS). The second is that web sync alone is not enough for the structure of the content. The third is a need for repeatable ingestion and update automation.